**Identifying a process that has no namespace or service account**

A process running outside Kubernetes cannot be described to SPIRE by pod namespace or Kubernetes service account, yet it still needs a registration entry (the mapping from runtime selectors to a SPIFFE ID) to use Workload Identity Federation with the Claude API. Host-level selectors fill that role. Matching on user ID 1000 is written `unix:uid:1000`. Matching by path uses `unix:path`, with one precondition: the unix workload attestor on the SPIRE Agent must be configured with `discover_workload_path = true`.